**Passing the AWS session token when editing a telemetry destination**

Three AWS credential values feed the curl request that updates an OpenTelemetry destination on Claude Platform on AWS: an access key ID, a secret access key and a session token. The first two travel in curl's `--user` option for SigV4 signing. The session token is sent separately as an HTTP header, and that header is named `x-amz-security-token`.

```bash
--user "$AWS_ACCESS_KEY_ID:$AWS_SECRET_ACCESS_KEY" \
-H "x-amz-security-token: $AWS_SESSION_TOKEN"
```